Users of a travel itinerary builder stare at a spinner while Claude Opus 5.6 reasons through a multi-city trip. To fill the wait, the developer rotates canned messages such as "Checking routes," which have no connection to what the model is doing.

Thinking titles are the feature for this gap. With `display: "titles"`, Claude Opus 5.6 can stream short titles that say what it's working on, and the interface can show them as progress. The developer sets that value and renders each title where the canned text used to be.

Two conditions apply. Titles take the place of the thinking summary, so a request that uses them gets titles instead of that summary. The feature is also in beta, on Claude 4 and later models.